# Worked example: translating Claude Desktop Code tab shortcuts from macOS to Windows and Linux

Claude Code runs inside the Claude Desktop app as the **Code** tab, where each conversation is a session. Suppose a Mac-using colleague shows you the session shortcuts and you work on Windows. Three substitutions convert them, and they also hold on Linux, where the app is in beta:

- **Cmd+Option** becomes **Alt**
- **Cmd+Ctrl** becomes **Ctrl+Alt**
- **Cmd** becomes **Ctrl**

Any shortcut that already begins with `Ctrl` is identical on every platform. Check for the two-key combinations first, then convert a lone Cmd.

| Action | macOS | Windows and Linux |
| - | - | - |
| New session | Cmd+N | Ctrl+N |
| Close session | Cmd+W | Ctrl+W |
| Switch between sessions | Ctrl+Tab / Ctrl+Shift+Tab | unchanged |
| Next / previous session | Cmd+Shift+] / Cmd+Shift+[ | Ctrl+Shift+] / Ctrl+Shift+[ |
| Take the focused session out of split view | Cmd+Ctrl+W | Ctrl+Alt+W |
| Select an environment | Cmd+Option+1 through 9 | Alt+1 through 9 |
| Open the **New environment** dialog | Cmd+Option+0 | Alt+0 |

An environment is the place where Claude runs. The two environment shortcuts apply on the new session screen in the current Code tab layout.

Notice the pair built on W. On Windows, Ctrl+W closes the session, while Ctrl+Alt+W only removes the focused session from split view.

To check a conversion, open the list of every shortcut available in the Code tab: Ctrl+/ on Windows, Cmd+/ on macOS.